The Usage and Cost Analytics API (beta) on Claude Platform supports spend attribution, top-consumer ranking and time series. For attribution, it breaks down cost and token usage by workspace, API key, model, service tier, or the identity that made each request. For ranking, it orders results by tokens, requests, or cost. For time series, it splits results into daily, hourly, or per-minute buckets suited to dashboards and finance reports.